**Jobs that run while nobody is looking**

Yusuf is a platform engineer with three agent workloads: a nightly scheduled report, an agent started by incoming webhooks, and a long job in which a coordinator agent hands out work to other agents according to the data it finds. Nobody watches any of them, and he learns what they cost from the invoice.

All three call for a session budget in Claude Managed Agents (beta `managed-agents-2026-04-01`). A budget is the control to reach for whenever a session runs without a human watching: cron-driven deployments, webhook-triggered agents, and long multiagent jobs whose coordinator fan-out is data-dependent.

Yusuf sets a maximum list cost through the `budget` parameter on `sessions.create`, since a budget can be attached only at creation. The platform tracks token cost across every thread in the session at public list prices. At the cap, the session idles with `budget_reached`, keeping its files, tool state, and conversation.